List Effective Spend Limits is a beta endpoint of the Claude API, called with `GET /v1/organizations/spend_limits/effective`. For each member, it lists two things: the effective spend limit and the period-to-date spend. The report is made of per-member rows, and the object for one row is `BetaSpendSummary`.

```
GET /v1/organizations/spend_limits/effective
```